**Q: I'm new to in-house litigation, and a grand jury subpoena just landed on my desk. Can I run it through the claude-for-legal subpoena skill like any other?**

Only as far as classification. The subpoena-triage skill in Anthropic's litigation-legal plugin treats a grand jury subpoena as criminal and places it outside the skill's scope. It tells Claude to flag the subpoena for immediate escalation to criminal counsel. The skill's steps say to stop at that point and escalate according to the plugin's `CLAUDE.md` configuration file, so the scope, burden and privilege analysis, objections framework and compliance plan that other subpoena types receive are not produced.